# Worked Example: Differentiating an Argument-Writing Lesson

Suppose a teacher brings Claude a lesson in which students read a text, learn its vocabulary and write a claim supported with evidence. The teacher wants versions for students below, at and above level. This example traces how the English language arts (ELA) rules of the `k12-lesson-differentiation` skill, from Anthropic's k12-teacher-skills repository, apply.

**Count the strands.** This lesson interweaves reading comprehension, vocabulary and writing, which is common in ELA. Under rule R2, all three remain in every tier, and each tier addresses the original standard. If vocabulary or writing is hard for the Below group, the instruction is to scaffold that strand and keep it.

**Find the hardest element.** Here it is writing a claim with evidence. The skill's ELA reference holds that the most demanding part of a standard is exactly what below-level students most need to meet with supports. It therefore stays in the Below version.

**Hold the prompt steady.** For writing lessons, the prompt and the writing purpose are the same in all tiers. Only structural support varies, through frames, organizers and models. Asking Below students for a summary while the others write an argument would reduce the writing purpose, and the reference rules that out. A Below student might receive a frame and an organizer and still produce an argument.

**Package the result.** Rule R1 calls for four pieces: a single teacher-facing plan spanning all levels, plus three student-only materials free of teacher notes, look-fors and rationale. Producing three per-level documents that blend teacher guidance with student tasks is the hybrid pattern that R1 names as a failure mode.